Suppose a compliance reviewer at a Claude Enterprise organization wants the transcript of a Cowork conversation held in Claude Desktop on an employee's own computer. Because that session ran on the user's machine, the reviewer can read it but not change it, and must find it in a list that offers no filter by user. The Compliance API calls these the local session endpoints and serves them at `/v1/compliance/apps/sessions/local`.